Which Claude model can deliver its reply incrementally? Any of the following twenty can: `claude-haiku-4-5-20251001`, `claude-haiku-5-5`, `claude-sonnet-4-6`, `claude-sonnet-5`, `claude-sonnet-5-5`, `claude-sonnet-5-6`, `claude-opus-4-5-20251101`, `claude-opus-4-6`, `claude-opus-4-7`, `claude-opus-4-8`, `claude-opus-5`, `claude-opus-5-5`, `claude-opus-5-6`, `claude-mythos-preview`, `claude-mythos-5`, `claude-mythos-5-1`, `claude-mythos-5-2`, `claude-fable-5`, `claude-fable-5-1`, and `claude-fable-5-2`. These are the supported models for Messages API streaming, the feature that a request enables by setting `"stream": true`.